# Decision guide: switching Claude Code's Bash sandbox on and off

Bash sandboxing limits where Claude's shell commands can write and which servers they reach. It can be controlled from the `/sandbox` panel or from your user settings file, `~/.claude/settings.json`.

**Do you want it in one project or across projects?** For one, use `/sandbox`. For all of them, add the following to `~/.claude/settings.json`. Claude can make the edit if you ask.

```json
{
  "sandbox": {
    "enabled": true
  }
}
```

**Do you want fewer prompts?** Regular permissions is the default sandbox mode. The alternative, auto-allow, has Claude Code approve most sandboxed Bash commands for you, and it takes two keys:

```json
{
  "sandbox": {
    "enabled": true,
    "autoAllowBashIfSandboxed": true
  }
}
```

The cost is review. Wherever sandboxed commands may write, auto-allow lets them modify or delete files without asking, and a script left there can run outside the sandbox later, for example if Claude asks to rerun it unsandboxed or you run it yourself. In Claude Code v2.1.345 and later, auto-allow doesn't approve commands in auto mode, which is a permission mode and not a sandbox mode.

**Do you want it off for the current project?** Run `/sandbox`, and on the **Mode** tab select **No sandbox**.

**Is that option absent?** Two conditions together can hide it: an administrator turned on `allowManagedDomainsOnly`, and you turned sandboxing on in `~/.claude/settings.json`. Removing the `sandbox.enabled` key from that file brings **No sandbox** back. Weigh the side effect first, because sandboxing then switches off in the other projects that depend on that file.